Catching coding mistakes and gating each model release were two jobs that Lovable gave to systems it built for running Claude reliably at consumer scale. The first job went to a fleet-learning layer, and the second to an eval loop (a repeated evaluation process) that every model release has to pass through. These systems, along with the question of how Lovable keeps improving itself, were covered by Cofounder and CTO Fabian Hedin in the Code with Claude session "How Lovable vibecodes production software at scale".